**Q: We keep two repos, one on Maven and one on Gradle, and both need to call the Claude API from Java. Is it the same library for each, and which version do I pin?**

Both builds pull the same library. Anthropic's Java SDK for the Claude API has the group `com.anthropic`, the artifact name `anthropic-java` and the version `3.24.0`. Only the syntax differs between the two tools.

In the Maven repo, add this dependency:

```xml
<dependency>
    <groupId>com.anthropic</groupId>
    <artifactId>anthropic-java</artifactId>
    <version>3.24.0</version>
</dependency>
```

In the Gradle repo, the three values are joined with colons:

```groovy
implementation("com.anthropic:anthropic-java:3.24.0")
```

If either project reaches Claude through a cloud platform, it also needs that platform's artifact, added next to `anthropic-java` with a matching version number.